**A colleague told me that per-session sandboxes for Claude Managed Agents mean writing our own queue consumer. True?**

Only if you choose that route. Managed Agents (beta) offers three setups for one self-hosted sandbox per session, and they differ in who claims the work:

- **Helm chart on Kubernetes:** Anthropic's dispatcher does the claiming and starts a pod on your cluster for every session.
- **Spawn script:** The `ant` CLI does the claiming, then calls a script you wrote, and that script can launch a sandbox on any platform.
- **SDK poller:** Your code handles both steps, claiming the work and launching the sandbox.

Your colleague described the third option. With the first two, Anthropic's tooling claims the work for you.